Whether an application calls Claude on Google Cloud (Anthropic managed or Google managed), on Amazon Bedrock including bedrock-runtime, on Claude Platform on AWS, on Microsoft Foundry, or directly on the Claude API, it can have Claude reason through a problem first using a stable feature. Zero data retention (ZDR) eligibility extends to that feature, subject to restrictions for Covered Models. Its name is thinking.